# Test plan: refusal paths for Linked billing

These cases cover a back end that uses Linked billing (beta, Claude API) to charge Claude usage to customers' own Claude organizations. A "customer-paid" request is one whose `billing_policy` sets `bill_to` to `user_profile`. One rule underlies cases 1 to 4: when Anthropic can't charge the customer, the API refuses the request and never shifts the cost to the developer.

| # | Setup | Expected result |
| --- | --- | --- |
| 1 | The customer has reached the monthly spend cap that they set for our app | Customer-paid request refused |
| 2 | The customer's organization has reached its monthly spend limit | Customer-paid request refused |
| 3 | No credit on the customer's account can pay | Customer-paid request refused |
| 4 | The connection between the customer's organization and their user profile has ended | Customer-paid request refused |
| 5 | A request uses customer A's OAuth access token | Only customer A can be billed |

**Case 4.** Run it three times, once for each usual ending: the customer unlinks our app, one of our Admins unlinks the customer in the Claude Console, and our back end ends the connection through the API.

**Case 5.** A customer's token counts as our operator service account, the non-human account that bills linked customers, but its reach is that one customer. This is what makes a separate credential per customer possible.

**Recovery check.** Where we decide to absorb the cost, our code resends the refused request as the operator service account with `bill_to` set to `self`. That path is unavailable to an organization that Anthropic has limited to billing customers.